An operations manager worries that a reworked support agent might make an extra change in the backend while answering a simple question, and still score a pass. He asks which tests would catch it. In the support-desk example eval from Anthropic's single-agent-loop-kit, as it stood at the as-tool run on 2026-10-09, coverage was partial. Tasks t13 to t17 set `only_expected_writes`, so unwanted writes were checked directly on them. Tasks t03, t05 and t06 checked them through `forbidden_actions`. Tasks t01 to t12 did not set `only_expected_writes`, so an extra write on those tasks was seen only through `compare.py`'s list of tasks whose writes changed. The run's plan listed this among the eval's gaps.